Whoever runs the container controls what it can reach on the network. In Claude Managed Agents (beta), that is you once tool execution happens in your own infrastructure, so the environment's `networking` settings have no effect there. Assumptions from cloud environments about `file` and `github_repository` resource mounting, or about memory stores, should not be carried over either, because those work differently. These conditions describe environments of type `self_hosted`.